Conventions that matter in only one part of a codebase can enter Claude Code's context just when that part is being worked on, which keeps context cost low. The catch is compaction: as with path-scoped rules, the instructions are gone until Claude touches that directory again. The mechanism is a CLAUDE.md placed in a subdirectory beneath the session's starting folder, such as `app/api/CLAUDE.md`, which is triggered by reading any file under `app/api`.